Twenty model IDs share one capability on Claude Platform. Two carry date suffixes: `claude-haiku-4-5-20251001` and `claude-opus-4-5-20251101`. Four others are 4.x versions: `claude-opus-4-8`, `claude-opus-4-7`, `claude-opus-4-6` and `claude-sonnet-4-6`. One is a preview, `claude-mythos-preview`. The remaining thirteen are `claude-fable-5-2`, `claude-fable-5-1`, `claude-fable-5`, `claude-mythos-5-2`, `claude-mythos-5-1`, `claude-mythos-5`, `claude-opus-5-6`, `claude-opus-5-5`, `claude-opus-5`, `claude-sonnet-5-6`, `claude-sonnet-5-5`, `claude-sonnet-5` and `claude-haiku-5-5`. Every one of them is supported by Claude Managed Agents, Anthropic's beta harness for long-running agent work.